`over_limit` is an optional object on `SDKContextUsage`, the TypeScript Agent SDK's structured `/context` report (exported since v0.3.232). It is present only when `total_tokens`, the estimated tokens in use, exceeds `raw_max_tokens`, the window. Inside it, `tokens_over` is the amount over, and `kind` is `"hard_limit"` or `"compaction_window"`. The `kind` value records how Claude Code resolved the window; it does not say whether the API accepts the next request.

```typescript
over_limit?: {
  tokens_over: number;
  kind: "hard_limit" | "compaction_window";
};
```